A robotics club's mentor wants students to try a coding agent without assembling an API request field by field. A ready pattern is in the `anthropics/terraform-provider-anthropic` repository on GitHub, under `examples/managed-agents/coding-agent`.

That example for the Anthropic Terraform provider (`anthropics/anthropic`) renders the entire request body for a Managed Agents session as one Terraform output, named `session_request`. This command prints it:

```bash
terraform output -raw session_request
```

The printed body can be passed to the Claude Platform SDK's method for creating a session. The SDK call is a necessary step, because sessions aren't resources in the provider: the configuration supplies the body, and the students' code starts the session with it.